A team building a meeting-room booking bot shows Claude's booking details on screen as they are typed out. They worry that a garbled request, with a missing room or a number where a name belongs, will reach their calendar function.

For tools defined with `betaZodTool`, the Claude TypeScript SDK handles this. With eager input streaming (`eager_input_streaming: true`, which sends tool input as it is generated), the SDK parses each tool input when its content block closes. The beta tool runner, `client.beta.messages.toolRunner`, then validates the result against the tool's Zod `inputSchema` and never calls `run()` on input that fails.

One case behaves differently. JSON that cannot be parsed at all rejects the runner iteration, so the `for await` loop over the runner throws and needs a try/catch. Tools made with `betaTool()` and a JSON Schema get no runtime validation, so those must validate inside `run`.